**New to this: my Python worker froze on an MCP tool for over five minutes, then gave an error. Why so long?**

*I'm using the Python SDK to run a self-hosted worker for Claude Managed Agents, with an MCP server wrapped as tools. I never configured any timeouts.*

You most likely hit the worker's tool call limit. With the Python SDK's self-hosted worker in Claude Managed Agents (beta), that limit is the backstop, or fallback, for a hung call to a wrapped MCP server when the MCP client has no timeout. It fires after 325 seconds, which is 5 minutes and 25 seconds, and only then does the hung call become an error tool result.

Putting a shorter timeout on your MCP client keeps a stuck call from waiting the full 325 seconds.